One upgrade mistake announced itself and the other stayed quiet. Assigning a string to a value that had turned into an object halted `terraform plan`. Comparing such a value with a string raised no error at all, yet it could lead Terraform to create, change, or destroy resources. Both came from the December 15, 2026 release of Anthropic's Terraform provider, which made some arguments and attributes objects and listed them, with the steps to follow, in its changelog.